Whether a client relationship is cooling, steady or warming is a quick question, while what motivates that client calls for a fuller answer. A financial advisor can get both readings for one client or household: a fast temperature check and a full behavioral profile. Both come from client-behavioral-profile, a skill in the Zocks Advisor Intelligence plugin on the Claude marketplace, which declines to work unless the Zocks MCP connection is set up.